# How to Build Page 1 of the Initiating-Coverage Report

These steps follow Task 5 (Report Assembly) of the initiating-coverage skill in the equity-research plugin of Anthropic's anthropics/financial-services repository. Task 5 treats page 1, the Investment Summary, as the report's most important page.

1. Set the header to "INITIATING COVERAGE". Do not use "Company Update".
2. Write a title that states the thesis. The skill's sample is "AI Platform Leader Positioned for 40% CAGR", where CAGR means compound annual growth rate.
3. Fill the rating box with six items: the rating, current price, target price, 52-week range, market cap and enterprise value. The rating is one of BUY, OUTPERFORM, HOLD, UNDERPERFORM or SELL.
4. Add the research analyst information, including credentials.
5. Insert the stock price performance chart as Figure 1.
6. Write 3-4 investment bullets. Mark each with the ■ character, give it a bold topic header followed by 3-5 sentences, and lead with key numbers.
7. Close with a financial summary table of 2-3 historical years and 2-3 projected years. Mark actual years "A" and estimated years "E".

The skill illustrates step 6 with a bullet about a sample company, Acme Health. TAM stands for total addressable market. The bullet begins:

```
■ **Vertical SaaS leadership and regulatory moat should enable $50bn+ TAM by 2030.**
Deep domain expertise in healthcare IT, strong customer retention (95%+ net revenue retention),
and cross-sell capabilities have driven Acme Health's market expansion.
```